The team behind a board-game rules assistant wants to try a Claude model that became available on Amazon Bedrock last week, and its developer assumes that this means scheduling a server upgrade first. The self-hosted Claude Managed Agents server, running on the `bedrock` provider, predates the model.

`inference.list_models` (`CMA_INFERENCE__LIST_MODELS`) covers this case. It controls whether the server reads Amazon Bedrock's lists of Claude models, and with those lists agents can use a model that came out after the server's release. The default is `true`, so the developer only needs to confirm that nobody switched it off:

```yaml
inference:
  provider: bedrock
  list_models: true
```

The setting applies only to `bedrock`. If the YAML file has to be edited, restart the servers afterward and check that they started.